**Q: I thought `platform_federated_authentication` was purely for workloads swapping OIDC tokens for API credentials. Why am I seeing entries tied to an OAuth app?**

The type covers more than workload exchanges. In the Claude Compliance API activity feed (`GET /v1/compliance/activities`), `platform_federated_authentication` records two kinds of attempt. The first is a federated workload identity trying to exchange an OIDC (OpenID Connect) token for Anthropic API credentials. The second is an OAuth app trying to authenticate with a token from its identity provider.

In both cases the activity records an attempt, which may have succeeded or been denied, and `status.outcome` reports the result. The field `event_data.oauth_app_id` helps separate the two kinds, since it is absent when the caller was not authenticating as an OAuth app.